Cost-band overlap between adjacent Claude model tiers means that tier order cannot be trusted to give cost order. In one measured program, the top tier at low effort cost about 0.8× the mid tier at medium effort on one draw and about 1.5× on another, and solved more cases both times. The mid tier's figure was itself a single draw. That mid-tier configuration also failed the quality floor, so even a bottom-up sweep would have escalated there.